**Could someone just paste a working curl command for putting a user into a Workspace as an admin? I keep fumbling the headers.**

Here is a full call to the Claude API's beta Create Workspace Member endpoint:

```bash
curl https://api.anthropic.com/v1/organizations/workspaces/$WORKSPACE_ID/members \
    -H 'Content-Type: application/json' \
    -H 'anthropic-version: 2026-10-21' \
    -H "Authorization: Bearer $ANTHROPIC_API_KEY" \
    -d '{
          "user_id": "user_01WxYzAbCdEfGhJkMnPqRsTu",
          "workspace_role": "workspace_admin"
        }'
```

Set `WORKSPACE_ID` to the target Workspace's ID, since it forms part of the URL, and swap in the real user's ID. The key in `ANTHROPIC_API_KEY` travels as a Bearer token in the `Authorization` header, which is wrapped in double quotes so that the shell expands the variable. The `anthropic-version` header is optional. The role can be changed to another allowed value, but not to `workspace_billing`.